The global propagator, set with `propagation.setGlobalPropagator(...)`, is what the Anthropic TypeScript SDK uses to send the `traceparent` and `baggage` headers under OpenTelemetry. Constructing a `TracerProvider` from `@opentelemetry/sdk-trace` does not register one, so this is a step of its own. Register a `CompositePropagator` whose `propagators` array contains a `W3CTraceContextPropagator` and a `W3CBaggagePropagator`.

```typescript
import { propagation } from "@opentelemetry/api";
import {
  CompositePropagator,
  W3CBaggagePropagator,
  W3CTraceContextPropagator,
} from "@opentelemetry/core";

propagation.setGlobalPropagator(
  new CompositePropagator({
    propagators: [new W3CTraceContextPropagator(), new W3CBaggagePropagator()],
  }),
);
```